**Q: Security pushed back on exempting Anthropic's entire AWS account in our RCP. Would a tighter exception work for EFS storage, and how would we know?**

It should, but it's unproven. For customer-owned storage in Enterprise Frontier Safeguards (EFS, in beta), a resource control policy (RCP) exception narrower than the whole account `804820989669` should be enough. Anthropic, however, has seen **Test setup** pass only with the account-wide exception, so plan for the possibility that a tighter version fails.

To find out, run **Test setup** in the Claude Console, at the step where you connect your bucket, once the policy change is in place. When a policy still blocks Anthropic, the test shows several failed checks.